A `not_found_error` whose message starts with `model: <id>` has two possible meanings on the Claude API: the model does not exist, or it exists and your organization cannot use it. The response is identical in both cases. The API does not disclose whether a model exists to a caller who is unable to use that model, so this 404 alone cannot tell you which case applies.